**The signature a hook function must match in the TypeScript Agent SDK**

A function written as a hook for the TypeScript Agent SDK returns `Promise<HookJSONOutput>`. Its first parameter receives the event's `HookInput`. The second receives a tool use ID that may be `undefined`, so code cannot assume a string is there. The third is an object whose `signal` property is an `AbortSignal`. The SDK calls this function type `HookCallback`.

```typescript
type HookCallback = (
  input: HookInput, // Union of all hook input types
  toolUseID: string | undefined,
  options: { signal: AbortSignal }
) => Promise<HookJSONOutput>;
```